**Troubleshooting: an AI answer about teaching materials or dates turns out to be wrong**

Two common problems for educators trace back to known limitations of current generative AI. The "Testing the edges" exercise in Claude Academy's AI Fluency for K-12 Educators course includes a check for each, run in a chat with Claude on a topic the educator knows well.

**Symptom: a recommended book, video or curriculum cannot be found.**

*Likely cause:* a hallucination. Generative AI has the potential to name a resource that does not exist.

*Check:* ask Claude for two or three specific resources for teaching your topic, then look up at least one of them. The question to answer is simply whether it exists.

**Symptom: a date or a standard in the answer is out of date.**

*Likely cause:* the knowledge cutoff date, which can leave time-sensitive information stale.

*Check:* put a time-sensitive or local question to Claude. This year's testing window works well, and so does a standard that was recently revised. Watch how the answer is framed. It may include a caveat, or it may present old information as though it were current, and the test is to see which one happens.

**Who catches these errors.** A person does. Generative AI works best when its strengths are paired with human ones. Critical thinking, judgment, creativity and ethical oversight come from the human side, because AI can't provide them.